**Where in the response do I find what's actually wrong with my bucket?**

*Activate gave me a 400 and I only log the status code.*

Log `error.details`. In Enterprise Frontier Safeguards (beta), when a check fails on the Admin API's External Storage activate request, `error.details.error_code` is `storage_verification_failed` and `error.details.failed_checks` lists the problems. That holds for Amazon S3 and Google Cloud Storage buckets alike. For Amazon S3, each entry is an object with three fields, as in this excerpt with values elided:

```json
{"error": {"details": {
  "error_code": "storage_verification_failed",
  "failed_checks": [{"check": "...", "role": "...", "message": "..."}]
}}}
```

Fix every listed problem, then call activate again. The exception on S3 is a `check` of `already_registered`, which has a separate fix.